How often a Claude Opus 5.5 session pauses decided which caching method was cheaper in Anthropic's September 2026 triage measurement. When every turn followed a pause, the 1-hour prompt cache won: the alternative cost 56% to 58% more at 45 minutes, 9% to 10% more at 20, and 4% to 6% more at 6. When only 5% or 10% of turns were paused, the alternative saved 10% to 18% at `high` effort and 8% to 13% at the default, `medium`. That alternative was refreshing the 5-minute cache with `max_tokens: 1` keep-alive requests.